A typo in the settings for self-hosted Claude Managed Agents sandboxes on Kubernetes halts the install with an error instead of being ignored, and the cluster receives nothing. The same happens when `platform` is left out, `image.registry` is blank, only one of the two image digests is given, or `egress.cmaServer` lists zero or multiple locations. Leaving `egress.clusterCIDRs` empty also fails, so the cluster's API endpoint is never reachable by omission; the exceptions are `egress.clusterIsPrivate: true` and `egress.mode: fqdnGke`. Each message identifies the offending setting. Helm performs these checks for the chart named `cma-sandboxes`.